**Do I really need a realm role for every MCP scope in Keycloak?**

*If I leave a client scope with no role assigned, nobody gets it until I grant it, right? This is for self-hosted Claude Managed Agents.*

The opposite happens: a scope with no role goes to every agent. In a Keycloak realm that accepts workload authorization grants signed by a self-hosted Claude Managed Agents deployment, each of the MCP server's scopes needs its own realm role.

Create the role so that it holds no other role, and keep it out of the default roles and out of every group. Then open the matching client scope and assign the role on the **Scope** tab. Do this for each existing scope and again for each new one.